**Q: My C# tool only changes a credential's `DisplayName`. No secrets are touched. Does that count as restricted?**

It does. In Claude Managed Agents (beta, header `managed-agents-2026-04-01`), a `limited` cloud sandbox gets 403 for creating or updating a vault and for even minor vault credential changes, such as editing only `display_name` or `metadata`. The field names vary by SDK: `displayName` in Java and PHP, and `DisplayName` and `Metadata` in C# and Go. If another organization owns the key, the 403 reaches sandboxes in stages from December 14, 2026. If the session's organization owns it, the error starts at a later date. Your rename may succeed for now, but it's a listed call and should move out of the sandbox.